`anthropic-version` is an optional string header on the Claude API's Remove RBAC Group Member endpoint, the DELETE call that takes a User out of an RBAC Group in a Claude Enterprise organization. The example request for the endpoint sets it to `2026-10-21`:

```bash
curl https://api.anthropic.com/v1/organizations/rbac_groups/$RBAC_GROUP_ID/members/$USER_ID \
    -X DELETE \
    -H 'anthropic-version: 2026-10-21' \
    -H "Authorization: Bearer $ANTHROPIC_API_KEY"
```

The RBAC Groups API is limited to Claude Enterprise, and it cannot change the membership of groups with source type `"scim"`, which an identity provider provisioned.